**Asana's Batch API**

The Batch API, `POST /batch`, bundles up to 10 Asana sub-requests into one call. Each entry of `data.actions[]` has the first shape below, and the response is an array of the second shape in request order:

```
{relative_path, method, data?, options?}
{status_code, body, headers}
```

The asana-api skill in Anthropic's claude-tag-plugins repository notes that every action counts separately against the per-minute rate limiter and the concurrent request limiter, so a 10-action batch consumes 10 requests. If any action would exceed limits, the whole batch returns `429`.